**How many functions do I touch to report partial build output from the sample Python async tool loop?**

Two. With async tools on the Claude Messages API, a slow call gets a `running` result right away, and a progress update is a later `running` result with new output. The sample loop doesn't send these.

Start with `take_finished`, the code that waits for and collects results. As written, it handles only calls that finish, so make it handle and collect new output from calls that are still running.

After that, change `add_results`, which builds the last message of results in `messages`. It must follow the rules for a response from Claude that you leave out of `messages`. It also has to tell a call's first running result from a progress update, and `status` is the same in both.